Calibrated trust, as Claude Academy's AI Capabilities and Limitations course defines it, has two parts. First, the user locates a task on the continuum of each of the four properties of AI that the course teaches. Second, the user matches verification habits and context habits to the position the task occupies, so the checking and the context supplied depend on the particular task.